A user can have the right Claude Code and tmux versions, a supported terminal, and the tmux options `focus-events` and `allow-passthrough` set correctly, yet still see dimmed `alt` text from someone else's Claude Code mod. When all the other tmux requirements hold, the next step is to ask the mod's author to check how the `Image` element receives its picture. Inside tmux it has to arrive as `png` or `rgba` bytes, not as a `file` path.